**Everyday use of Claude Code: what ended and what began in 2.1.328**

For a developer working interactively, Claude Code 2.1.328 removed some behaviors and introduced others. The table sets them side by side. Code Mode is the mode in which Claude runs scripts that make tool calls.

| Area | What 2.1.328 left behind | What 2.1.328 does |
|---|---|---|
| `/bug` | Repeated Enters could send a report or open GitHub | It asks Yes or No before sending |
| `/code-review`, on most models | Reuse, simplification and efficiency cleanups now belong to `/simplify` | It reports only bugs and CLAUDE.md violations |
| Code Mode speed | A 0.75 second pause followed most scripts in auto and bypass-permissions modes | The pause is removed |
| Code Mode edits | An edit that changed nothing stopped the script | The script continues |

Other changes are additions. On most models, `/code-review` marks each finding Important, Pre-existing or Nit. Each summary ends with a suggested fix, and the list for a clean review reads "Code review found no issues." Code Mode uses fewer tokens through shorter tool descriptions, and it shows the command a script is running, along with its output, while it runs. The `/list-agents` command shows its list to the user alone, and Claude lists sessions itself when needed.

The starting permission mode also differs for some users. With Claude Opus 4.6 or Sonnet 4.6 on Amazon Bedrock, Google Cloud's Agent Platform, Microsoft Foundry or the Claude apps gateway, interactive sessions that have no permission mode begin in auto mode. For those models on third-party providers, plan mode uses auto mode and Bash prompts offer it, as on newer models, unless `disableAutoMode` turns both off.